On quiet weekends, the sync worker at a theater ticketing service overwrites its saved position with an empty value and loses its place in the Claude event log. The catch-up loop for the Compliance API Activity Feed, which fetches activities recorded since the last poll, guards against that. In pseudocode:

```text
cursor = stored_cursor
loop:
  page = GET /v1/compliance/activities?before_id={cursor}&limit=5000
  store(page.data)
  if page.first_id is not null:
    cursor = page.first_id
  if not page.has_more: break
persist(cursor)
```

Two response fields drive it. The cursor advances to `first_id` only when that field is not null, so a response without one leaves the existing position intact. The loop breaks when `has_more` is false. `store(page.data)` runs for every page, while `persist(cursor)` sits outside the loop and runs once, after the last page has been read.